**Sumble: Account Research Inside Claude**

Sumble is a plugin listed in the Claude marketplace on claude.com. Its tagline reads "Deep research any account's teams, tech, and people," and its stated purpose is to let a user research any company directly from Claude. An account, in this setting, is a company that the user is studying, and target accounts are the ones the user has chosen to focus on.

The marketplace listing describes the research at two levels. The first is an overall view of an organization, which answers three questions: which technologies it uses, who works there, and which roles it is hiring for. The second level looks inside a target account, where the listing says users can explore how teams are structured, how reporting lines run, and which initiatives are active.

Four of the plugin's tools have organizations or technologies as their subject:

- `FindOrganizations`
- `EnrichOrganization`
- `MatchOrganizations`
- `SearchTechnologies`

Three of these names pair a verb (find, enrich, match) with organizations, while the fourth applies the verb search to technologies, the same subject as the "tech" in the tagline.

On the matter of time saved, the listing makes one claim of its own: Sumble turns hours of manual account research into a single query. That statement is how the Claude marketplace listing characterizes the plugin.